**"Could not load credentials" in Claude Code on Bedrock**

"Could not load credentials" is an error that Claude Code can report on Bedrock or Vertex. Claude Code uses the standard provider SDKs, so the fix matches that for any AWS or GCP CLI tool. On Bedrock, confirm that this command works:

```bash
aws sts get-caller-identity
```

Also confirm that `AWS_REGION` is set to a region where your model is enabled.